Deciding which repositories or organizations Claude should access on a GitHub Enterprise Server instance doesn't have to be finished at once: an admin can pick some now and extend the selection afterward. The choice is made by installing the Claude Code GitHub App, once it has been created, from its GitHub App page on the instance. This step is part of the setup for Team and Enterprise plans.